**Staff are asked to approve the gateway settings**

At a logistics company, dispatchers keep calling the help desk because the app waits for their approval before it uses the company's gateway address and sign-in provider. Dmitri, who delivers those settings from a bootstrap server, wants the rollout to need no action from them.

Claude Desktop on third-party (3P) treats `inferenceGatewayBaseUrl` (the gateway URL) and `inferenceGatewayOidc` (the deprecated but still working identity provider object for gateway sign-in) as consent-required keys. A value that a bootstrap server delivers applies only after the user approves it, unless machine-scoped device management set that server's address. The `trustBootstrapDelivery` key overrides that default.

Dmitri can set the bootstrap server's address through machine-scoped device management, or move the two values into an MDM profile, the local configuration file or the Enterprise Admin Console. Values set in those three places need no approval.